**Q: I never learned PromQL properly and it always slows me down. Am I right that Grafana Assistant can write those queries from a plain question?**

Yes. Grafana Assistant, the Claude-powered multi-agent assistant from Grafana Labs, automatically generates queries in the PromQL and LogQL query languages from natural language. Anthropic's case study gives this sample question: "What's the request latency for my checkout service?" Given a question like that, the assistant finds the relevant metrics on its own and constructs the appropriate query. The case study presents this automatic query generation as a way of eliminating technical barriers.